A consultancy ships the same meeting-room booking assistant to several clients. One client uses Claude through Google Cloud and another through Microsoft Foundry. The engineers would like an SDK to run their calendar functions automatically, and they need to know whether that works for both clients.

The tool runner in Anthropic's SDKs, which executes tools when Claude calls them and keeps the conversation state, is supported in beta with the Messages API for all models on three relevant platforms: Claude Models on Google Cloud (Anthropic managed), Claude Models on Google Cloud (Google managed) and Microsoft Foundry. It therefore makes no difference which of the two Google Cloud offerings the first client has.

The engineers should build the assistant on the Messages API. Tool runner support for Managed Agents is not listed for these three platforms; it is listed only for the Claude API and Claude Platform on AWS.